**Why do I see both `public_key` and `verifier_key`? Are these two separate keys?**

They are one key in two encodings. Each `log_keys` entry from `GET /v1/compliance/transparency_log/keys` (Access Transparency transparency log, beta, Compliance API) gives `public_key` as a base64 DER `SubjectPublicKeyInfo`. It gives `verifier_key` as a C2SP note-verifier string:

```text
<origin>+<key_hash>+<base64 key>
```

The last part is not identical to `public_key`, because a type identifier sits in front of the DER bytes. For `ecdsa_p256_sha256` that identifier is the single byte `0x02`. For `ml_dsa_65` it is the byte `0xff` and then the text `axt.anthropic.com/ml-dsa-65`. Check `algorithm` first, and pass over any key type you do not support.